Retained resources are the likely obstacle when a stack won't delete: the EFS file system that stores persistent files and the ECR repository that stores container images might both be retained. The fix is to remove the two manually, deleting all images from ECR first, and only then to run the destroy again.

```bash
aws efs delete-file-system --file-system-id fs-XXXXX

aws ecr delete-repository \
  --repository-name claude-code-dev \
  --force

cdk destroy
```

That procedure is the "Can't Delete Stack" entry for the Claude Code Agent's AWS CDK stack in riv2025-long-horizon-coding-agent-demo, an Anthropic repository that is archived and unmaintained.